**New to the Zoom Video SDK for Web here. Is it true that my screen share can end even though my code never stopped it?**

Yes, that is correct. The host may force a user to stop sharing, and the Zoom Video SDK for Web reports this through the `passively-stop-share` event, whose payload is a `PassiveStopShareReason` enum. The screen share guide in the Zoom plugin from the anthropics/knowledge-work-plugins repository lists handling that event among its key points. Its React example resets an `isSharing` state flag when the event arrives, which switches the button from "Stop Sharing" back to "Share Screen":

```typescript
const handlePassiveStop = () => {
  setIsSharing(false);
};

client.on('passively-stop-share', handlePassiveStop);
```

The same example removes the listener with `client.off('passively-stop-share', handlePassiveStop)` in its effect cleanup.